Listing groups, group members, roles, role permissions, users, organizations, projects, or project attachments through Anthropic's Compliance API does not involve the `after_id` and `before_id` cursors, and no single sort order is shared among these endpoints. A client continues while `has_more` is `true`, handing each response's token to the following request. Files differ again, being fetched one ID at a time with no pages. The token is returned as `next_page` and submitted as `page`.